The Compliance API's session endpoints list the sessions that your users run in Claude apps and agents, such as Cowork and Claude Code, and retrieve the transcripts of those sessions. A Compliance Access Key with the relevant scope is required. As content endpoints, they serve Claude Enterprise data only.